**Setting up a send-to-user tool for async tools**

A send-to-user tool, such as `send_to_user`, lets Claude pass a message to the user while async tool calls are running on the Claude Messages API. Async calls are slow calls that the application answers with `status: "running"` and completes later. Setup has two parts. First, declare the tool in `tools` on the first request, just as with the wait tool that Claude calls to pause for a result. Second, write a system prompt instruction telling Claude to use the tool for reports that it gives before waiting on another call, and to reply in ordinary text when no call is running.